`output_format` is a deprecated parameter in the `params` of a request sent to the Claude API's beta Create a Message Batch endpoint (`POST /v1/messages/batches`). It holds a schema that specifies Claude's output format for structured outputs. The parameter will be removed in a future release, and `output_config.format` is its replacement, so batch requests that need an output schema should use the newer field.